A customer support director wants her escalation team to try a ticketing connection in Claude for a few weeks before the rest of the company gets it. Her first idea was to turn it on for everyone and ask others to ignore it.

Enterprise-managed auth, on Claude's Team and Enterprise plans, supports a real pilot through role-based permissions. During the connector's Managed authorization setup under Organization settings > Connectors, the admin selects only the escalation team's custom role on the Roles step and leaves the built-in roles unchecked. Members on the User, Admin, Owner or Primary Owner role won't get the connector. When the trial goes well, the admin opens the connector's Configuration tab, clicks "Edit" next to Applied roles, and adds "User, Admin, Owner, Primary owner" or more custom roles.